**Q: Archived SSH sessions leave folders on our host. Any cleanup from inside Claude Desktop?**

Look for the Delete folder button on the archived session. Claude Desktop v19.39161.1 (December 17, 2026) added it to archived SSH sessions on third-party installs that don't use the Admin Console.

The deletion runs through hooks on the SSH host. After the person confirms, the host's `WorktreeRemove` hook deletes the folder that the host's `WorktreeCreate` hook originally made. The folder goes together with everything in it, so copy out any files you still need before you confirm. If your install uses the Admin Console, this addition doesn't cover it.